**`cachePoint` in a user message**

The `cachePoint` part enables prompt caching for a user message sent to Claude on Amazon Bedrock. It goes in the message's `content` list, after the text part whose processing should be saved for follow-up requests. In Python:

```python
user_message = {
  "role": "user",
  "content": [
    {"text": "..."},
    {"cachePoint": {"type": "default"}}
  ]
}
```

The `"..."` stands for the long prompt. Claude caches the work done on content before the cache point, which is why the text part comes first.